**Pinning (beta): what it does for an MCP server's tools**

Pinning fixes the tool list that a remote Model Context Protocol (MCP) server supplies to the Messages API's MCP connector. It is available with either the `mcp-client-2026-09-15` or the `mcp-client-2026-11-21` beta header. Under those headers the API records the list that each server returns, and the developer can pin it. The feature exists because a server can change its tools at any time. With a pinned list, such a change does not alter what Claude receives partway through a conversation.